**Q: Which `fetch_` tools does the Close MCP server list?**

The Claude marketplace listing for the Close MCP server, which connects Claude to Close CRM via the Model Context Protocol (MCP), shows nine tools whose names begin with `fetch_`. Grouped by the object in each name, they are:

- Contacts: `fetch_contact`
- Leads: `fetch_lead`, `fetch_lead_status` and `fetch_lead_smart_view`
- Opportunities and pipelines: `fetch_opportunity`, `fetch_opportunity_status` and `fetch_pipeline_and_opportunity_statuses`
- Templates: `fetch_email_template` and `fetch_sms_template`

The same listing also has a separate family of tools whose names begin with `find_`, such as `find_opportunities`, along with search tools such as `lead_search`.